A wedding florist has a list of inbox chores: hear right away when the venue writes, get newsletters out of sight, keep an eye on shipments of vases, and read one digest each morning. He wonders whether these are separate problems.

In Anthropic's Email Agent Demo, the listener-creator skill covers all of them. The skill is meant for five kinds of request:

- notifications about specific emails, such as "notify me when boss sends urgent emails"
- automatic handling of certain emails, such as "auto-archive newsletters"
- monitoring for patterns, such as "watch for package tracking emails"
- scheduled actions, such as "daily email summary at 9am"
- custom email workflows

For requests like these, the skill creates listeners, which are TypeScript files that monitor email events and run custom logic when conditions are met.